**Q: We want the Claude desktop app, but model calls have to go through our own cloud account. Is that possible, and who bills us?**

Yes. Claude Desktop on third-party (3P) is a deployment mode of Claude Desktop that routes all model inference through a provider your organization configures. That provider handles both inference and billing.

The supported choices are:

- Google Cloud's Agent Platform
- Amazon Bedrock, including Amazon Bedrock Mantle
- Microsoft Foundry
- Claude Platform on AWS
- Claude Models on Google Cloud (Anthropic managed)
- Any compatible LLM gateway that you operate
- The Anthropic API directly

It is still the Claude Desktop app. You install it and give it a configuration that points to the provider you picked.